**Moving beyond one shared key in self-hosted Claude Managed Agents**

Out of the box, everyone who calls a self-hosted Claude Managed Agents server presents the same secret, the server API key. When people and services should call under their own identities, the server can also accept tokens issued by an OpenID Connect (OIDC) identity provider and assign roles according to the groups those tokens carry. This feature is single sign-on. Turning it on doesn't retire the shared key, which keeps administrator access.